**Small side project here, a chat bot moving to Claude Sonnet 5.5. How can I tell quickly whether preserved thinking means work for me?**

Answer one question, the one that opens Step 0 of a preserved-thinking migration: does your harness (the code that builds your Claude API requests) change earlier turns, the system prompt or the tool list between requests of a conversation? Count indirect changes too: a URL whose bytes change, an MCP tool list that isn't pinned, or a proxy. Those parts matter because Claude Sonnet 5.5 ties each `thinking` block's `signature` to the `system` prompt, the `tools` and the messages before it. If the answer is no, stop there. You have nothing to migrate, and integrations that leave sent content unchanged never notice the check.